**`anthropic.lib.tools.mcp`**

`anthropic.lib.tools.mcp` is the module of the Anthropic Python SDK that holds its helpers for Model Context Protocol (MCP) servers. The helpers, among them `async_mcp_tool`, `mcp_message` and `mcp_resource_to_content`, convert MCP types to Anthropic API types, which cuts the boilerplate of working with MCP tools, prompts and resources.

They require Python 3.10+ and the SDK's `mcp` extra:

```sh
pip install anthropic[mcp]
```